**Q: A guest joined one of our Slack channels and suddenly Claude Tag can't find the database client our setup script installs. The channel's environment is still selected. What happened?**

If Claude is running with channel-only access there because a guest is present, its sessions run on the standard environment, the sandbox with only the standard set of tools. That holds regardless of your environment settings. The channel's own **Environment** choice, any channel rule matching its name, the workspace setting, the **Slack** page setting, and the organization's default environment are all passed over in that channel. Changing those settings won't bring the database client back while Claude Tag runs with channel-only access.